**Turning off an export tool while one export is still running**

Say a custom export tool must be switched off while one of its async calls is unfinished. On the Claude Messages API, don't delete the definition. If the model lacks mid-conversation tool changes, which are in beta, answer any new call with a `failed` result stating that the tool is no longer available. If the model has them, withdraw the tool instead; the unfinished call will still accept its late result afterward. The block that performs the withdrawal is `tool_removal`.